**How do I attach something in the Claude phone app? My friend's iPhone shows "Files" but mine doesn't.**

In both Claude for iOS and Claude for Android, tap "+" and then pick one of three options: "Camera," "Photos," or "Files." The difference you noticed comes from the app version. Some versions of Claude for iOS label the third option "Add files" instead of "Files," so look for that wording on your iPhone and tap it to upload your document. On Claude for Android the three choices read "Camera," "Photos," and "Files."